**Q: A few loose worries before I run `/start` in Anthropic's productivity plugin: everyone on my team goes by nicknames, my calendar isn't connected, and I doubt one setup session will catch everything. How is that handled?**

A: The notes in the `start` skill address all three. On names, they say "Nicknames are critical" and tell Claude to always capture how people are actually referred to. On missing connections, they tell Claude to skip a source that isn't available and note the gap, which would apply to an unconnected calendar. On completeness, they say memory grows organically through natural conversation after bootstrap, the first-run step in which Claude learns your shorthand and writes `CLAUDE.md` and the `memory/` directory.